A plugin maintainer at a robotics company pushed a fix and wonders which commit of his repository was last picked up. The Anthropic Terraform provider (public beta) shows this in the `last_sync_read_sha` attribute of its `anthropic_beta_plugin_marketplace` data source. The attribute holds the commit read by the last synchronization attempt that reached the repository, whether or not that content was then accepted. Seeing his commit there confirms that it was read, and he checks `sync_status`, the outcome of the most recent synchronization, to learn about acceptance.

An older commit can also appear, because an attempt that ends in `failed_auth` or `failed_transient` leaves `last_sync_read_sha` unchanged. The value is null until an attempt has first read the repository, and it is null for a plugin marketplace that is not synchronized from a repository.